**Keeping an experimental agent away from production credentials**

Picture a prototype agent that browses public websites and a production agent whose vault stores the credentials for changing order records. Both use Claude Managed Agents (beta) on Claude Models on Google Cloud (Anthropic managed), and the prototype should have no path to the production vault. Giving each its own workspace in a shared project falls short, since a Google Cloud IAM role covers all of a project's workspaces. The layout to use is two Google Cloud projects, each holding the workload and vault for one trust level.